**Add-in data folders are open to inspection**

The folders that hold Claude Office add-in data are plain and readable without running anything. For that reason the export-data guide in Anthropic's claude-for-msft-365-install plugin suggests pointing a skeptical admin at the folder itself. The storage paths are also printed by both export scripts in their help output: `--help` for the macOS script `export-addin-data.sh`, and `Get-Help` for the Windows script `export-addin-data.ps1`.